**Q: The Claude API says my workspace is "not found" and quotes an identifier I never sent. Has the workspace been deleted?**

Not necessarily. A 404 `not_found_error` with the message ``Workspace `<uuid>` not found.`` means that the `anthropic-workspace-id` header names a workspace outside your API key's reach. The identifier looks unfamiliar because the message uses the workspace's UUID instead of its `wrkspc_` ID. Possible causes include these:

- The workspace doesn't exist.
- The key works only in a different workspace.
- The key is scoped to the organization, and its owner can't access that workspace.

Compare the header value with the key's scope and the owner's access.